Detaching a file from a Claude Managed Agents session (beta) calls for the ID of the attachment, not the `file_id` used to attach it. The attachment is a resource with an identifier of its own, in the form `"sesrsc_01ABC..."`. Ruby code gets it from the return value of `client.beta.sessions.resources.add` and later passes it, plus the session's ID in `session_id:`, to `client.beta.sessions.resources.delete`.

```ruby
attachment = client.beta.sessions.resources.add(session.id, type: "file", file_id: file.id)
resource_id = attachment.id

client.beta.sessions.resources.delete(resource_id, session_id: session.id)
```